A platform engineer inherits a setup that runs Claude Managed Agents tools inside NVIDIA OpenShell sandboxes. Several pieces of it look like odd detours, and she wants to know which ones exist only because of upstream bugs and when she can delete them.

The answer is in the anthropics/claude-quickstarts GitHub repository, in `managed-agents/self-hosted-sandboxes/openshell-policy/ISSUES.md`. That file records what running the openshell-policy reference implementation against OpenShell turned up, and it is addressed to OpenShell's maintainers to confirm and fix. Each entry says what was run, what happened, what was expected and what the repository does about it in the meantime. Her rule for cleanup follows from that layout: once an issue is fixed upstream, the workaround its entry names can go.